A bookkeeper at a small agency wants incoming invoices sorted and logged overnight, but she has tried automation tools before and gave up when they asked her to map every branch and handle every edge case. Tasklet, a productivity software startup based in North America and built on the Claude Platform, works differently. Its users describe what they want an agent to do, and the agent reasons through how to get it done, with no predefined workflow branches to draw. Anthropic's case study on Tasklet contrasts this with most workflow automation tools, which require users to think like programmers and start over when something unexpected happens. Her overnight requirement is covered as well: everything in Tasklet runs in the cloud, so the agents keep working 24x7 even after she closes her laptop.